# Case study: one Go consultancy, four customer clouds

A small consultancy ships the same Claude-powered Go service to customers on different clouds. Each engagement began by matching the customer's platform to an Anthropic Go SDK package under `github.com/anthropics/anthropic-sdk-go/v2`.

**The retailer said "AWS".** That word covers two packages: `bedrock` for Amazon Bedrock and `aws` for Claude Platform on AWS, the latter available in beta. The retailer meant Bedrock, which raised a second question about the endpoint. On `bedrock-mantle` the code would use `bedrock.NewMantleClient`, which streams over SSE. The retailer used the `InvokeModel` API on `bedrock-runtime`, so the candidates were `bedrock.WithLoadDefaultConfig(ctx)` and `bedrock.WithConfig(cfg)`.

**The publisher ran Claude Models on Google Cloud (Google managed).** The `vertex` package fits that offering. It provides `vertex.WithGoogleAuth(ctx, region, projectID)` and, when a credentials value is passed in, `vertex.WithCredentials(ctx, region, projectID, creds)`.

**The logistics firm also said "Google Cloud" but had chosen the Anthropic managed offering.** Copying the publisher's setup would have used the wrong package. Claude Models on Google Cloud (Anthropic managed) goes through `googlecloud`, a beta client created with `googlecloud.NewClient(ctx, cfg)` and a `googlecloud.ClientConfig`. The firm preferred to keep the workspace out of source code, so it set `ANTHROPIC_GOOGLE_CLOUD_WORKSPACE_ID` instead of the config's `WorkspaceID` field.

**The manufacturer used Microsoft Foundry with Microsoft Entra ID.** The consultants called `foundry.NewClient(cfg)` from the `foundry` package and filled the `foundry.ClientConfig` with `Resource` and `AzureADTokenProvider`. With key-based access they would have set `APIKey` and `Resource`, or exported `ANTHROPIC_FOUNDRY_API_KEY` and `ANTHROPIC_FOUNDRY_RESOURCE`.